**The `claims` field of `patches.json`**

`claims` is a per-finding field in `patches.json`, the working record of the fix job in the Claude Security plugin for Claude Code. It can hold three entries: `targeted`, `no_new_vulnerability` and `behaviour_unchanged`. Each has the shape `{state, evidence}`, and `state` is `CONFIDENT`, `NOT_CONFIDENT` or `UNSURE`.

```json
"targeted": { "state": "CONFIDENT", "evidence": "one hunk, export.py:88-94, only the query construction moved" }
```

A unit whose status is `patch_written` needs all three. Any other unit carries only the claims that the verifier, the agent that checks the fix, actually stated.